**Listing batches with a gcloud access token**

With a gcloud access token as the bearer credential, a developer can list Message Batches by placing the project and workspace ID directly in the request path. The variables `ANTHROPIC_GOOGLE_CLOUD_PROJECT` and `ANTHROPIC_GOOGLE_CLOUD_WORKSPACE_ID` supply those two values in this curl command:

```bash
curl https://claude.googleapis.com/v1/projects/$ANTHROPIC_GOOGLE_CLOUD_PROJECT/locations/global/workspaces/$ANTHROPIC_GOOGLE_CLOUD_WORKSPACE_ID/invoke/v1/messages/batches \
    -H 'anthropic-version: 2026-10-21' \
    -H "Authorization: Bearer $(gcloud auth application-default print-access-token)"
```

The request is how the Claude API's List Message Batches endpoint (beta API reference) is called on Google Cloud, Anthropic managed.